`VectorDB`, the Python vector database class in the Claude Cookbook's Contextual Retrieval guide (September 2024), keeps a metadata dictionary alongside each chunk's embedding. The dictionary has five keys. `doc_id` and `original_uuid` are copied from the document, while `chunk_id`, `original_index` and `content` are copied from the chunk.

```python
metadata.append(
    {
        "doc_id": doc["doc_id"],
        "original_uuid": doc["original_uuid"],
        "chunk_id": chunk["chunk_id"],
        "original_index": chunk["original_index"],
        "content": chunk["content"],
    }
)
```